**We tear down test setups with `terraform destroy` every night. Can a memory store survive that?**

An archived one does. The Anthropic Terraform provider stops managing a memory store once someone archives it. `terraform destroy` then succeeds, but it leaves the store and any documents still in it, so a passing teardown job doesn't prove that they're gone.

The cleanup happens through the API, in two steps. List the memory stores with `include_archived` to find the archived store's ID, and then delete the store. If people archive stores in your test setups, add those two calls to the nightly job after the destroy.